**Which Claude UI-automation tool is HIPAA eligible?**

*Driving a desktop or driving a browser: which of those Messages API tools does HIPAA readiness include?*

Only the desktop one. The computer use tool (the `computer` toolset or tool) is HIPAA eligible. It is client-side, and its screenshots and files are captured and stored in your environment rather than by Anthropic.

The browser use tool (the `browser` toolset) is also client-side: Anthropic doesn't run the browser actions or retain page content beyond standard API handling. Even so, HIPAA readiness doesn't cover it, and requests that include it are not blocked. An organization with HIPAA readiness enabled must keep protected health information (PHI) out of browser use without an error to warn it. Both tools are eligible for zero data retention (ZDR) on `/v1/messages`.